**Checking how many people used it each day**

The morning after enabling combined chat and task work for his architecture practice, an admin wants to know how many colleagues tried it. He starts messaging team leads for a show of hands.

The Enterprise analytics dashboard already tracks this for the new unified Claude experience, which brings chat and Cowork together. Admins who can view analytics find a page named Chat and Cowork unified under Apps, and it shows daily active users.

Two details affect how he reads it. New activity can take up to two days to show up, so a low number the next morning may just be the delay. Also, the page appears for every organization that can turn on the new unified Claude experience, whether or not it is on yet, so seeing the page doesn't confirm that the feature is enabled.